A travel startup has an agent that assembles multi-city itineraries over many small steps. It runs on Claude Models on Google Cloud (Anthropic managed), and the founders want to keep using Sonnet or Haiku models while getting better overall trip plans.

Claude Platform's advisor tool suits workloads like this, where most turns are mechanical but the plan matters a lot. A faster, lower-cost executor model generates the bulk of the tokens at its own rates and consults a higher-intelligence advisor model for guidance. For the Messages API beta on Claude Models on Google Cloud (Anthropic managed), the supported Sonnet models are Claude Sonnet 5.6, Claude Sonnet 5.5, Claude Sonnet 5 and Claude Sonnet 4.6. Two Haiku models are supported as well: Claude Haiku 5.5 and Claude Haiku 4.5. To use the feature, the startup adds a tool of type `advisor_20260301`, with the advisor model, to the request's `tools`.